**Is AI finding serious security bugs something to plan for in a few years, or is it happening already?**

Anthropic's position in its guide "Zero Trust for AI agents" is that it is already happening. The guide states, "This is not a future concern," and gives its reason: models can already find serious vulnerabilities that traditional tooling and human reviewers have missed for years. The point sits within the guide's larger argument that frontier AI models are shrinking the gap between vulnerability and exploit from months to hours. Anthropic notes that this speed benefits defenders who adopt the tools and also attackers, so the guide treats AI-accelerated threats as a present condition.